**Q: Opposite problems: Claude Tag butts in on everything in one channel and says nothing at all in another. Why?**

These usually have different causes. Where Claude Tag answers things it should leave alone, it likely lacks clarity about its job or role in that channel. Give it a job in the channel instructions, the person-written rules it reads in every new thread. For example, state the channel's purpose, say what Claude should pick up, and add a line such as:

```
Otherwise stay quiet unless tagged.
```

Instruction edits apply to new threads, so test in a fresh one. Where Claude doesn't respond, it is probably not turned on for that channel, and whoever manages Claude Tag is the person to ask to turn it on there.